A data analyst working through an example notebook hits a snag and wants to tell the maintainers right away. The repository in question, Claude Cookbooks (anthropics/claude-cookbooks on GitHub), asks for three steps first. They appear in its Issue & Contribution Guidelines, stored at `.github/ISSUE_GUIDELINES.md`.

First, she should search the existing issues, since her question or bug may already be reported. Second, she should check the Claude Documentation at docs.claude.com, where many questions are already answered. Third, she should review the repository's CONTRIBUTING.md file, which covers development setup and contribution guidelines. The guidelines group these steps under the heading "Before You Open an Issue."